**SSO sign-ins appear, email-link sign-ins do not**

One member's SSO sign-ins may keep showing up in an organization's log while another member's email-link or social-login sign-ins stopped after November 13, 2026, with the older entries still present. The likely explanation is the second member's email domain. Activities tied to a member's account, which also include account deletions and sign-outs, began to be recorded only when the parent organization has verified that domain, while SSO sign-in recording was unchanged. The log with this rule is the Compliance API Activity Feed.